# Where Claude Opus 5.5 runs, and for how long

Claude Opus 5.5 was released on September 22, 2026. It carries the status "Active (legacy)": it is still available, but it is no longer the current Opus model. Its retirement will come no sooner than September 22, 2027, which is an earliest possible date and not a scheduled shutdown. Developers who use the model should consider migrating to Claude Opus 5.6.

Seven platforms offer Claude Opus 5.5, and the model ID, the string that names the model, takes three forms across them.

- `claude-opus-5-5` serves five platforms: the Claude API, Microsoft Foundry, Claude Platform on AWS, Claude Models on Google Cloud (Google managed) and Claude Models on Google Cloud (Anthropic managed).
- `anthropic.claude-opus-5-5` belongs to Amazon Bedrock.
- `global.anthropic.claude-opus-5-5` belongs to Amazon Bedrock (bedrock-runtime).

The prefixes go with Bedrock, not with Amazon in general. Claude Platform on AWS takes the short form.

Set beside its successor in the lineup comparison, Claude Opus 5.5 matches on almost every line. Both models have a context window of 1M tokens and a maximum output of 128K tokens. Both charge $4 for input and $20 for output per million tokens. Both run adaptive thinking (the model decides how much to think) at all times, and both default to `medium` for the effort parameter that steers it. The single line that differs is the reliable knowledge cutoff, the date through which a model's knowledge is most extensive and reliable: June 2026 for Claude Opus 5.5 and October 2026 for Claude Opus 5.6.